**Q: I barely touched the monthly API credits that come with my Claude Max plan. Can I get money back for them, or save them for next month?**

Neither is possible. The monthly API credits included with Claude Max, Ultra, and Team plans come as part of the plan and aren't purchased, so they can't be refunded. They also expire at the end of each billing cycle, which means unused credits from one cycle don't carry into the next. Don't confuse them with usage credits, which you buy yourself: a purchased usage credit balance stays on your account after you cancel, although it can only be used with an active paid plan.